**Invite expiration: 21 days, fixed**

Invite expiration on Claude Platform is set at 21 days. An invite to join an organization expires that long after it is issued, and the period isn't configurable, so an organization can neither lengthen nor shorten it. Invites are among the resources that the Admin API manages programmatically for Claude Console and Claude Enterprise organizations. Deleting pending invites that you no longer need is a recommended practice.